The whistleblower sources checklist in the internal-investigation skill (employment-legal plugin, Anthropic's claude-for-legal repository) serves matters alleging retaliation for protected activity. Its items include the complainant interview, the original complaint or tip in written form if one exists, and records related to the underlying allegation, described as "the thing complainant blew the whistle on". It also calls for records of any adverse action taken against the complainant after the protected activity, interviews of decision-makers and the respondent, and email and messaging review of decision-makers in the relevant timeframe.